A provisioning script at a board-game publisher gives every contractor a reduced role on the rules-explainer agent, which runs on Claude Managed Agents. A code comment claims the role "locks them out of the agent's conversations."

The comment is wrong. The script assigns `workspace_restricted_developer`, the Admin API name for the Workspace Limited Developer role on Claude Platform. Its restrictions exist only in the Claude Console interface, where the member can't open or start sessions, open memory stores, manage deployments, or download or delete files on the Files page. Their purpose is to help keep members from seeing session content by accident.

They aren't a security control. A contractor who uses an API key or runs `ant auth login` has the same access as a Workspace Developer, and the role is allowed to create API keys.